The `earnings-preview` command is a slash command in the equity-research vertical plugin of Claude for Financial Services, Anthropic's `anthropics/financial-services` repository on GitHub. It is defined in `plugins/vertical-plugins/equity-research/commands/earnings-preview.md`. Its front matter gives the description "Build a pre-earnings preview with scenarios" and an argument hint showing that the command takes a company ticker:

```yaml
---
description: Build a pre-earnings preview with scenarios
argument-hint: "[company ticker]"
---
```